`client.beta.deployments.pause(id)` pauses a scheduled deployment in Claude Managed Agents (beta header `managed-agents-2026-04-01`, which the SDK sets automatically). The raw HTTP form is `POST /v1/deployments/{deployment_id}/pause`. Pausing suppresses scheduled cron triggers from that point on and sets `paused_reason: {"type": "manual"}`. Sessions that are already running continue, and manual runs remain permitted. In the Python SDK, for an existing `deployment`:

```python
client.beta.deployments.pause(deployment.id)
```